**Q: Our staging tests are eating the Priority Tier capacity meant for production, and we never opted them in. What's going on?**

There is no opt-in. Once an organization has a Priority Tier commitment on the Claude API, Messages API requests use that prioritized capacity by default, because `service_tier` defaults to `"auto"`. You opt out per request by passing `"standard_only"`, which restricts the call to standard capacity. In the Python SDK:

```python
client = anthropic.Anthropic()

message = client.messages.create(
    model="claude-opus-4-8",
    max_tokens=1024,
    messages=[{"role": "user", "content": "Staging smoke test"}],
    service_tier="standard_only",
)
```

Add that argument to the staging calls and leave production on the default. This matters only to holders of existing commitments; Anthropic has stopped selling new ones.